When an external key stops working, the Claude API's webhooks (beta) have an event type for the failure and another for the key working again. A handler can match the two by `external_key_id`, the key's `ekey_...` ID, which is in the data of both. The other fields are `organization_id` and `id`, and `id` is deprecated in favor of `external_key_id`. The failure has the `data.type` value `external_key.failed`, and the return to working order has the value `external_key.recovered`.